Permissions handed to an AI agent at deployment and left static stay active indefinitely, which Anthropic identifies as persistent exposure. Granting access only when it is needed and revoking it automatically narrows both the exposure window and the blast radius of a compromise. Deciding what an agent may do is the job of a permission model; deciding the timing and duration of those permissions is a separate control, which Anthropic's guide "Zero Trust for AI agents" calls privilege scoping.